**Q: So once Anthropic's Claude marketing tool clears a blog post, no lawyer needs to read it anymore?**

No, a lawyer still reads it. Content submitted for formal review after passing through the Anthropic legal team's Claude-powered marketing self-review tool is triaged to the right lawyer with the issues pre-flagged. Mark Pike, Associate General Counsel at Anthropic, put it this way: "I still read the blog post. I'm still reviewing the work. But this is helping us move with more speed." What changed was the timing. According to Anthropic's December 2025 article, turnaround for marketing review dropped from two to three days down to 24 hours after the team implemented the tool in its queues.